**How a Telegram bot token gets stored for Claude Code**

A Telegram bot token is a credential, which is why the file holding it receives `chmod 600` once it is written. Before that, the token has its whitespace trimmed and the state directory is created with `mkdir -p`. Any existing `.env` is read first so that other keys survive, and the value goes unquoted on the `TELEGRAM_BOT_TOKEN=` line. Afterwards the user is shown the same status report that a run without arguments produces. These are the instructions Claude gets from `/telegram:configure <token>` in the Telegram plugin of Anthropic's claude-plugins-official repository.